With `client.beta.vaults.credentials.create(...)`, an SDK method of Claude Managed Agents (beta), you place a credential in a vault, and the category of the credential determines its key. An MCP credential is keyed by the MCP server URL, held in `mcp_server_url`. An environment-variable credential is keyed by `secret_name`, the name of the variable:

```json
"mcp_server_url": "https://mcp.notion.com/mcp"
"secret_name": "NOTION_API_KEY"
```

The first line comes from an `mcp_oauth` credential and the second from an `environment_variable` credential.